**`data` and `next_page` in the List Environments response**

`data` and `next_page` are the two fields returned by List Environments (`GET /v1/environments`), a beta method of the Claude API. `data` is the list of environments, an array of `BetaEnvironment` objects. `next_page` is either a string or null: as a string it is the token for fetching the next page of results, and as `null` it signals that there are no more. The example below shows only two fields of the environment.

```json
{
  "data": [
    { "id": "env_011CZkZ9X2dpNyB7HsEFoRfW", "name": "python-data-analysis" }
  ],
  "next_page": "page_MjAyNS0wNS0xNFQwMDowMDowMFo="
}
```